**Worked example: pricing a job on Claude Sonnet 5 and Claude Opus 5**

A team expects a job to use 2 million input tokens and 400,000 output tokens, with no caching. Prices are quoted per MTok (million tokens), input first and output second.

Claude Sonnet 5 costs $2 / $10 USD per MTok. That began as introductory pricing and was made the standard price on August 10, 2026. The rise to $3 / $15 USD per MTok that had been scheduled for September 1, 2026, was cancelled, so the estimate uses the lower pair: 2 × $2 + 0.4 × $10 = $8.

Claude Opus 5 (`claude-opus-5`) costs $5 / $25 USD per MTok, matching Claude Opus 4.8, which it improves on. The same token counts come to 2 × $5 + 0.4 × $25 = $20. The model, launched July 24, 2026, has thinking on by default, up to 128k output tokens, and a 1M token context window as both default and maximum.

If the job runs as a Claude Managed Agents session, a session budget enforces a ceiling. Budgets are hard caps priced at public list rates and expressed in cents: "500" is $5, so a $20 cap is "2000". A session that hits the cap pauses with `budget_reached` instead of beginning another model request, and continues once the budget is changed or removed. A budget on a deployment applies to each session it starts.

The team's older code called `claude-opus-4-7` with `speed: "fast"`. Fast mode for Claude Opus 4.7 ended on July 24, 2026, and that request now errors, without the drop to standard speed that Claude Opus 4.6 performs. Claude Opus 4.7 stayed available at standard speed; keeping fast mode means moving to Claude Opus 5 or Claude Opus 4.8.